The compaction API and client-side compaction differ in where the summarizing of conversation context happens. The compaction API works on the server and allows effectively infinite conversations. It launched in beta on February 5, 2026 and was available on Claude Opus 4.6. Client-side compaction came earlier, on November 24, 2025, as an addition to Anthropic's Python and TypeScript SDKs, where it manages context automatically through summarization when `tool_runner` is used.